# Questions about things missing from a Claude API OpenTelemetry trace

A trace is made of spans, each one step of a request. A destination is where the Claude API exports its spans.

**Why is there no span for my own tool?**
`anthropic.custom_tool_use` is emitted by the Anthropic SDK running in your application. So are `anthropic.messages.tool_runner` and the client span of each request. Set up SDK tracing to receive them.

**Where will that span sit once SDK tracing is on?**
With the Messages tool runner, the SDK helper that executes your tools and returns the results to Claude, it sits under `anthropic.messages.tool_runner`. A request finishes when the model asks for a custom tool. A span such as `anthropic.custom_tool_use get_weather` follows, and then the next `anthropic.messages.create` client span, whose child is an API server span with the same name.

**Why do I see token counts and tool names but no messages?**
That is how the default content mode, Metadata only (`metadata_only` in the SDK), looks. It exports identifiers, timing, status, token counts, and text that you picked, including agent and tool names and descriptions and MCP server names.

**After switching to Full content, where is the text?**
Open the `anthropic.messages.create` server span. The response is in `gen_ai.output.messages`, the request's messages are in `gen_ai.input.messages`, and the system prompt is in `gen_ai.system_instructions`.

**Can a Full content destination still export only metadata?**
Yes, when the organization has a HIPAA or FERPA data-handling restriction with Anthropic. Its destinations then send metadata regardless of mode and also omit refusal categories, `user.id`, and batch requests' `custom_id`. SDK spans are unaffected.